Re-enabling a Claude Managed Agents (beta) webhook endpoint is done in Console, after you resolve the issue that caused the automatic disable. The endpoint's machine-readable `disabled_reason` tells you what that issue was. All three auto-disable cases (a redirect response, a non-public IP address, sustained delivery failures) are reversible in this way, unless you replaced the endpoint with a new one. Turning it back on doesn't recover the gap, as events emitted while it was disabled aren't replayed.